**Q: Turning thinking off completely must be the way to use the fewest tokens in computer use. No thinking, no thinking tokens. Right?**

Anthropic's tests found otherwise for Claude 4.6 models. On end-to-end UI automation tasks, low effort (the lowest adaptive thinking level) used fewer total output tokens than disabling thinking entirely. The explanation Anthropic gave is that the model made fewer mistakes and needed fewer retry cycles.

Accuracy did not suffer either: low effort matched or slightly exceeded the no-thinking result. These findings appear in the May 13, 2026 article "Best practices for computer and browser use with Claude," which called low the best option for cost-sensitive, high-throughput workloads on Claude 4.6 models.